**A first request fails when every tool is hidden**

A developer wants the model to begin with no tools on offer, so each one is declared as withheld. The beta header `inline-tools-2026-09-15` is set, yet the opening Claude Messages API request comes back with a 400 error. The missing piece is a `tool_addition` block in `messages`, which the exemption requires along with the header. The fix is to include that block or to leave one tool non-deferred (a tool search tool counts). The setting that triggered the error is `defer_loading: true` on every entry of `tools`.